`while IFS= read -r -u "$stream" event` is the reading step of the interactive session loop in Anthropic's `ant` CLI (2.14.1 or later, with `jq`). It pulls one JSON line at a time from the descriptor holding a Claude Managed Agents (beta) event stream, already transformed to `type`, `text` and `err` fields. The loop breaks on `session.status_idle` or `session.status_terminated`, prints agent text, and prints errors.

```sh
while IFS= read -r -u "$stream" event; do
  case $(jq -r .type <<<"$event") in
    session.status_idle|session.status_terminated) break ;;
    session.error) printf '\n[Error: %s]\n' "$(jq -r '.err // "unknown"' <<<"$event")" ;;
    agent.message) jq -r '.text // empty' <<<"$event" ;;
  esac
done
```